An events company invites caterers into planning channels as Slack guests. Ingrid, the admin, wants Claude to keep helping there, but the workspace-level instructions include internal notes on negotiating with suppliers. She needs to know which written instructions the caterers might see.

The answer depends on her choice for How should Claude work in channels with guests, a setting of Claude Tag, the Claude that works in Slack channels.

- **Channel only:** she should treat the channel's own instructions as visible to guests, along with the instructions in any access bundle attached directly to that channel.
- **Full access:** she should also treat everything the scope inherits from above as visible to them.

Because the negotiating notes would be inherited from the workspace, Ingrid picks Channel only and rereads the channel's instructions and directly attached bundles. Guests can read Claude Tag's posts under either option.